**We're adding a "stop and do this instead" button on top of Claude Managed Agents. One request or two? Python backend.**

One request is enough. Put a `user.interrupt` event first, which stops the running agent, and a `user.message` event after it, which carries the new direction:

```python
client.beta.sessions.events.send(
    session.id,
    events=[
        {"type": "user.interrupt"},
        {
            "type": "user.message",
            "content": [
                {"type": "text", "text": "Instead, update the changelog first."},
            ],
        },
    ],
)
```

Be careful about what your button displays afterward. The call returns as soon as both events are queued, which says nothing yet about whether the agent has stopped. The session stays `running` until the agent applies the interrupt, and the `user.interrupt` event then appears on the event stream. Managed Agents is a beta feature.